The Claude app connects to remote MCP servers from Anthropic's cloud, not from your computer. As a result, it can't reach localhost, and the MCP server needs a public HTTPS URL. The Claude app also differs from Claude Code in that it connects only on the standard HTTPS port. Leave the port number out of the URL and keep the path, as in `https://rooms.example.com/mcp`.